**Does a `cmek_preserve` event mean a person looked at the case?**

*I'm reading our Access Transparency events and assumed a CMEK content preservation entry only appears when a human at Anthropic triggers it. I'd also like to know what the reason codes look like.*

The event alone doesn't imply a human started it. Access Transparency writes a `cmek_preserve` event, which records CMEK content preservation, in either case: when a human reviewer initiated the preservation, and when an automated safety pipeline did. Anthropic clarified this on July 10, 2026. The same update documented two preservation reason codes, `policy_violation_investigation` and `csae_report`.